`gatingHooks`, `modules` and `wasm` sit under `contents` in the report from Claude Code's `claude plugin validate --json`. A mod is a plugin whose code registers event handlers. `gatingHooks` (v2.1.290 or later) shows whether each mod hook able to refuse an action, such as a `tool.call` hook, has a `.catch` handler; every item gives `module`, `pattern`, `hook` and `hasCatch`. `modules` has one item per hooks module, with fields such as `hooks` and `uses`, or is `null` when it's unknown which code loads. `wasm` gives the WebAssembly each hooks module compiles. Those last two require v2.1.326 or later.